**We call the Messages API, so I take it all our traffic is automatically in scope for Access Transparency?**

Using the Claude Messages API is the starting point, and further conditions apply. Access Transparency, which records human views by Anthropic personnel, covers prompt and response content from two sources: the Messages API and Claude Code sessions. Three conditions then narrow that:

- The API or feature must be eligible for zero data retention (ZDR), as marked in the feature eligibility table of Anthropic's data retention guide.
- The product or platform must be listed as covered in the Surface eligibility table.
- No exclusion may apply, such as a partner-operated platform or data in customer-owned storage on Claude Platform.

Content that fails any of these is not covered.